# One session under the long-running conventions, from start to stop

Anthropic's GitHub repository anthropics/cwc-long-running-agents includes an example `CLAUDE.md` that lays out how a Claude Code agent should spend each session on a project that spans many sessions. In order, the instructions run as follows.

**1. Read the handoff note.** The first action, ahead of everything else, is to read `PROGRESS.md`, the note that the previous session left behind. When no such file exists yet, Claude is told to create it with four sections and leave them empty:

```markdown
## Done

## In progress

## Next

## Notes
```

**2. Check the starting state.** Claude then runs `git log --oneline -10` to see the latest commits, and runs the project's smoke test once (or `npm run build` / `npm test`). The purpose is to know that the session begins from a working tree and not from a broken handoff.

**3. Work on a single item.** Exactly one entry from `PROGRESS.md` is the session's job. It has to be finished, with tests passing and a screenshot verified, before another is started.

**4. Commit along the way.** At meaningful checkpoints Claude is to `git add` new files and make its own commits with descriptive messages.

**5. Update the note.** Once an item is complete, `PROGRESS.md` gets three edits: finished work is checked off, what was learned is added, and what comes next is noted. The stated reason is that "Future sessions read this file cold."

**6. End of session.** The `Stop` hook, a script that runs when the session ends, commits tracked changes. That automatic commit is an addition to the checkpoint commits in step 4 and does not replace them.